**My OAuth server always hands back a refresh token. Should it do the same when Claude exchanges an assertion for Enterprise Managed Auth?**

No refresh token for that grant. With Enterprise Managed Auth, which auto-connects an organization's users to your connector on Claude Team and Enterprise plans, Claude uses the grant `urn:ietf:params:oauth:grant-type:jwt-bearer`. Your authorization server validates the identity assertion (the signed JWT that Claude presents), finds the user, and returns a standard OAuth token response. That response should include `expires_in` and leave out the refresh token.

Don't turn refresh tokens off everywhere, though. The interactive OAuth flow relies on them, so keep issuing them there and withhold them only for the JWT bearer grant.